**Review and storage settings of a Workspace created without privacy options**

A new Claude API Workspace with no privacy settings in its creation request has Anthropic's human review turned on (`human_review` is `enabled`) and uses `internal` for `transcripts_storage`. Its `safeguards_storage` depends on the organization: `none` under zero data retention, and `internal` otherwise. These are the values that apply when the beta Create Workspace request (`POST /v1/organizations/workspaces`) leaves out `inference_data_privacy`, a parameter that needs the `efs-2026-10-01` beta header value when it is included.

```json
{
  "name": "Sandbox"
}
```